**Token-counting endpoints on a Claude Code gateway**

Token-counting endpoints are an optional part of an LLM gateway for Claude Code. They are `/v1/messages/count_tokens` in the Anthropic Messages format, `/model/{model}/count-tokens` in the Amazon Bedrock InvokeModel format, and `count-tokens:rawPredict` in Google Cloud's Agent Platform rawPredict format. If the gateway omits them, Claude Code estimates context usage from character counts. The Claude apps gateway, Anthropic's self-hosted gateway, has a special case: in some sessions a `501` from token counting can lead Claude Code to send a billed model request for the count.